# Pull request: move the contract-drafting service to `claude-fable-5-2`

**Summary.** This Python service sends Messages API requests to Claude Opus 5.5 on the Claude API and on Claude in Microsoft Foundry. It uses fast mode and the advisor tool (beta).

```python
model = "claude-opus-5-5"  # Before
model = "claude-fable-5-2"  # After
```

**Changes in this diff**

1. *Advisor.* The advisor's `model` was Claude Fable 5.1, which a Claude Opus 5.5 executor accepts. With Claude Fable 5.2 as executor that pairing returns a 400 error, as would Claude Opus 5.5. It's now `claude-fable-5-2`; the only other valid choice is `claude-mythos-5-2`.
2. *Fast mode, Claude API.* `speed: "fast"` stays, since Claude Fable 5.2 has fast mode there. Cost will be re-baselined against fast mode prices.
3. *Fast mode, Foundry.* Foundry selects fast mode differently: `speed: "fast"` is deleted, and requests target a `claude-fable-5-2-fast` deployment (available for deployments hosted on Anthropic).
4. *Header cleanup.* `fast-mode-2026-02-01` is gone because Claude Fable 5.2's fast mode doesn't need it. Callers on the Claude API that still send it won't break.

**Note for future ports.** `speed: "fast"` must be removed in Claude Managed Agents and on any platform or hosting option where fast mode isn't listed for the model.

**Confirm before merging**

- [ ] Data retention, first. Claude Fable 5.2 requires 30-day retention. An organization on a legacy zero data retention (Legacy ZDR) arrangement has to enable 30-day retention for the workspace or confirm eligibility with its Anthropic account team; otherwise every Claude API request to the model returns a 400 `invalid_request_error`.
- [ ] Rate limits. Claude Fable 5.2's limit is separate from Claude Opus 5.5's, and its token limits are lower at each tier, so compare them with peak load.